Zero is the number of formula errors allowed in a finished workbook. A cell showing #NAME?, #N/A, #VALUE!, #DIV/0! or #REF! means the Excel model does not meet the delivery standard. This requirement is written for all Excel files, not only financial models, and it comes from the `xlsx` spreadsheet skill that Anthropic includes with the Excel demo agent in its claude-agent-sdk-demos GitHub repository.